### Late result as a plain user message?

"When my export job completes, I was going to send 'Export finished: ...' plus its output as ordinary user text. It's our own job and the final result, so I trust it. This is async tools on the Claude Messages API."

Send it as a second `tool_result` block for the same call instead. That's how async tools deliver an outcome after the first result with `status: "running"`. All tool output counts as untrusted: first results, late results and the output of every other tool while a call is running. Output can carry text from places you don't control, even when the job is yours. It belongs inside `tool_result` blocks, not in `system` prompts or plain user `text` blocks.